Customer Economics is a heading within Customers & Distribution in the report template of the initiating-coverage skill, part of the equity-research plugin in Anthropic's anthropics/financial-services repository. It lists four metrics: the LTV/CAC ratio (customer lifetime value divided by customer acquisition cost), net retention rate, churn rates and expansion rates.